An astronomy club's app asks Claude for a small web page of tonight's visible planets. Its eval script drops each generated page into a temp folder, and later nobody can tell which reply made which file.

A runner built with the claude-api skill records such a file in two steps. First it saves the file under the variant directory, the folder for the version being tested (`baseline` or `v<N>`), for example as `baseline/out/case_3.html`. Then it adds the file to the trace turn that produced it:

```json
{"role":"assistant","content":"...","attachments":[{"kind":"html","ref":"baseline/out/case_3.html"}]}
```

The `ref` is written relative to the flow root, `.claude/hillclimb/<flow>/`. With that entry in place, the skill's full viewer displays the page on that turn. The lite report only links the trace file, where the `ref` tells the reader which file to open.